**Q: My Claude Managed Agents coordinator has dynamic workflows enabled. A teammate's session code sets a budget amount of "2500". Is that really a $2,500 cap, and do we even need it?**

It is $25, since the budget's amount is expressed in cents. Keep it: when an agent has dynamic workflows on (runs that handle work with many pieces), its session should be given a budget. You set the budget when creating the session, as in this beta call from the Python SDK:

```python
session = client.beta.sessions.create(
    agent=orchestrator.id,
    environment_id=env.id,
    async_tools={"type": "enabled"},
    budget={"type": "limit", "max_list_cost": {"amount": "2500", "currency": "USD"}},
)
```

The amount is a string. A $5 limit would be written "500".